A startup founder, Wen, pays for Claude Code with an API key and wants to see what the automatic safety checks on commands consume. He has been scrolling through a session transcript looking for them and finds nothing.

Those checks come from auto mode, and when the server's checks don't reach a session, Claude Code makes its own classifier requests. The individual requests don't appear in the session transcript, so Wen is looking in the wrong place.

On Claude Code v2.1.326 and later, the `/usage` and OpenTelemetry totals include Claude Code's own classifier requests for credentials such as an API key, a cloud account, or an Enterprise `/login` sign-in. Wen should confirm his version, then open `/usage` in the terminal or look at his OpenTelemetry data.